An internal auditor wants to find out who created a particular API key on the Claude Platform several months ago. Her company had audit logging switched on only last week, and she hopes the older event can still be retrieved from it.

It cannot be retrieved through the Claude Platform Compliance API. Logging begins once the API is enabled for an organization, and historical activities from before that point aren't available. Admins can filter the activity feed, the API's log of security-relevant events, by time range, but a range set earlier than enablement has no logged activity behind it.

Creating an API key is a tracked event, so keys created since last week are covered. For any organization, the record starts when its Anthropic account team enables the API on request.